**`${CLAUDE_SESSION_ID}` in Claude Code skills**

`${CLAUDE_SESSION_ID}` is a string substitution for skills that Claude Code 2.1.9 added on January 16, 2026. It gave a skill access to the ID of the current session. As a substitution, it is written as a placeholder that stands for that session ID.

```
${CLAUDE_SESSION_ID}
```